**Q: I've been treating `.with_raw_response` and `.with_streaming_response` in the Anthropic Python SDK as interchangeable. Is there a real difference?**

Yes, they differ in when the HTTP response body is read. With `.with_raw_response`, the SDK reads the full body as the request is made. The exception is a method that streams its result, as with `stream=True`.

With `.with_streaming_response`, which you use as a context manager, the body is read only when you call a method such as one of these:

- **All at once:** `.read()`, `.text()`, or `.json()`
- **In pieces:** `.iter_bytes()`, `.iter_text()`, or `.iter_lines()`
- **As the object that the method returns:** `.parse()`

Choose `.with_streaming_response` when you want to control when and how the body gets consumed.